# Troubleshooting: `claude-opus-5-5` is missing on ClaudeForFoundationModels 0.1.4

**Applies to:** projects that depend on version 0.1.4 of ClaudeForFoundationModels, from the `anthropics/ClaudeForFoundationModels` repository.

## Symptom

You find `claude-opus-5`, but you are looking for `claude-opus-5-5` and your installed version does not include it.

## Cause

The two identifiers look alike, yet they name different models that were added in different releases. Version 0.1.4, dated 2026-07-24, added `claude-opus-5`. The model `claude-opus-5-5` followed about two months later, in version 0.2.1 on 2026-09-22. A project still on 0.1.4 predates that addition.

## Fix

1. Confirm the exact identifier you need. If it is `claude-opus-5`, version 0.1.4 already added it and the model alone gives no reason to upgrade.
2. If it is `claude-opus-5-5`, move to 0.2.1, the release that introduced it.
3. Before upgrading, read the warning below, because the path from 0.1.4 to 0.2.1 passes through 0.2.0.

## Warning: a breaking change lies between the two versions

Version 0.2.0, released on 2026-09-09, was marked as containing a breaking change. It adopted Xcode 27 beta 5, which is a beta build, and it started to replay assistant turns (the model's replies in a conversation) as the API sent them. Although 0.2.1 itself reported only a new model, reaching it from 0.1.4 means crossing that change. Compare your Xcode version with Xcode 27 beta 5, and retest conversations that contain earlier assistant turns once the upgrade is done.